**Our dashboard sums `input_transformations` entries across all Claude API responses, and the preserved-thinking number looks catastrophic. Is the damage that bad?**

Probably not, because summing entries inflates it. On models with preserved thinking, such as Claude Fable 5.1 and Claude Haiku 5.5, each `thinking` block's `signature` records the conversation that produced it. If your app edits an earlier turn, the API in `drop_block` mode drops the thinking after the edit and reports it in `input_transformations`. A block that fails this check once fails again on every later request that replays it, so one stale block keeps adding entries as the conversation grows. Change the dashboard to count new dropped blocks per conversation. That number tells you whether a fix worked.